**`claude --resume` and the teammate shutdown refusal**

A former agent team teammate that you resume yourself with `claude --resume` can hit the Claude Code refusal `Only a teammate can approve a shutdown request`. Claude Code gives that refusal when a shutdown approval comes from a session that isn't running as a teammate. Nothing was sent as a result of the attempt. To end the resumed session, enter this command at its prompt:

```text
/exit
```